`group_skill_shares_revoked` is an activity type in the Claude Compliance API activity feed, `GET /v1/compliance/activities`. It records a bulk revocation of an RBAC (role-based access control) group's skill shares in one organization. Two optional string arrays identify what was affected: `skill_ids` holds the tagged IDs of the skills and `plugin_ids` holds the tagged IDs of the plugins whose share with the group was revoked. The `revoked_count` number covers both kinds, since it is the combined size of `skill_ids` and `plugin_ids`.